When picking a model ID for an autonomous agent, a developer can choose among seven Opus IDs (`claude-opus-4-5-20251101`, `claude-opus-4-6`, `claude-opus-4-7`, `claude-opus-4-8`, `claude-opus-5`, `claude-opus-5-5`, `claude-opus-5-6`), four Sonnet IDs (`claude-sonnet-4-6`, `claude-sonnet-5`, `claude-sonnet-5-5`, `claude-sonnet-5-6`) and two Haiku IDs (`claude-haiku-4-5-20251001`, `claude-haiku-5-5`). Also available are three Fable IDs (`claude-fable-5`, `claude-fable-5-1`, `claude-fable-5-2`) and four Mythos IDs (`claude-mythos-preview`, `claude-mythos-5`, `claude-mythos-5-1`, `claude-mythos-5-2`). Together these make up the supported model list for Claude Managed Agents, which is in beta.